People using a recipe-planning chat often type three thoughts in a row: "vegetarian," then "no mushrooms," then "feeds six." The developer built a buffer that locks the input box until the agent replies to each one.

With Claude Managed Agents, messages queue on the session, which is one run of an agent. Events can be sent while the session is `running` or `idle`, and they are processed in order. The app can send each thought as a `user.message` immediately, without waiting for a response to the previous one.

Two states still need handling because they accept only settle events. One is a session waiting on the client (`stop_reason: requires_action`), where a `user.message` returns a 400 unless the session has async tools. The other is a session paused at its budget (`budget_reached`).